# Porting hooks between the Python and TypeScript Claude Agent SDKs

Hook callbacks look alike in both languages of the Claude Agent SDK. Each takes input data, a tool use ID and a context, in that order. A handful of names and capabilities differ.

| Purpose | TypeScript | Python |
| - | - | - |
| Matcher option for a failed callback | `onFailure` | `on_failure` |
| End the current turn (set to false) | `continue` | `continue_` |
| Async mode | `async` | `async_` |
| Third argument | Holds `signal`, an `AbortSignal` for cancellation | Reserved for future use |

**Failure handling.** The option takes `"continue"` or `"block"` and has no value by default. With `"block"`, a failing callback blocks the action, except on events such as `Stop` and `SubagentStop` that ignore the option. It needs TypeScript SDK v0.3.317 or Python SDK v0.2.177, or later.

**Top-level output.** `systemMessage`, which shows the user a message, keeps its name. Both it and `continue` are accepted on every event, but some events discard them or deliver them elsewhere.

**Background work.** An async hook starts a task and returns at once. The logging functions below are yours to define, and the optional `asyncTimeout` is in milliseconds under the same name in both languages.

```python
async def async_hook(input_data, tool_use_id, context):
    asyncio.create_task(send_to_logging_service(input_data))
    return {"async_": True, "asyncTimeout": 30000}
```

```typescript
const asyncHook: HookCallback = async (input, toolUseID, { signal }) => {
  sendToLoggingService(input).catch(console.error);
  return { async: true, asyncTimeout: 30000 };
};
```

**A TypeScript-only output.** `classifierContext`, returned from `PostToolUse` in TypeScript SDK v0.3.236 or later, gives the auto mode permission classifier a short note on the result. It is length-capped and synchronous-only. A user statement relayed there may be weighed as user intent, because the callback runs in your application's process.